**How the `skills` field loads skills**

The `skills` field in a Claude Code custom subagent's agent file lists skills to preload. Those skills are loaded in full when the subagent starts, unlike in the main conversation, where skills load on demand. Make sure the skills exist in `.claude/skills` before listing them. With this frontmatter line, both skills are loaded at startup:

```yaml
skills: accessibility-audit, performance-check
```